An empty agenda is not a reason to cancel the monthly working session of the Model Context Protocol (MCP) Governance Working Group. The charter measures this at twelve months: either the previous 6 months saw no such cancellation, or a change of cadence was documented. The group's non-binding advice is measured at the same point, with its input to Core Maintainers recorded in at least 1 contested governance decision. These are twelve-month success criteria, dated 2027 Q4 if approval is taken as November 2026.